# How to start a Zoom App on a local machine

The zoom-apps-sdk skill, part of the partner-built Zoom plugin in the GitHub repository anthropics/knowledge-work-plugins, covers web apps that run inside the Zoom client. These steps follow the early part of its path for newcomers and add two of its warnings about development.

**1. Prepare before writing code.** Run the preflight checks in `RUNBOOK.md`, then read `concepts/architecture.md` to understand how Zoom loads and communicates with your app.

**2. Build the Hello World.** The third step of the path is a first Express + SDK app from `examples/quick-start.md`, with ngrok set up for local development.

**3. Guard the SDK's initialization.** The Zoom Apps SDK works only inside Zoom, and `zoomSdk.config()`, the call that initializes it, throws anywhere else. The skill says always to wrap the call in try/catch and fall back to a browser view:

```javascript
try { await zoomSdk.config({...}); } catch { showBrowserPreview(); }
```

**4. Update the Marketplace whenever ngrok restarts.** A free ngrok URL changes on restart. After each change, 4 places in the Zoom Marketplace need the new address:

- Home URL
- Redirect URL
- OAuth Allow List
- Domain Allow List

The skill suggests considering a paid ngrok plan, which gives a stable subdomain.

**5. Continue along the path.** Four steps remain, in this order. Learn the running contexts, meaning the places where an app runs, such as inMeeting, inMainClient and inWebinar. Implement In-Client OAuth with PKCE. Add features from the 100+ SDK methods. Finish with troubleshooting.